`SDK/x64/h/customized_ui/` is the folder in the Zoom Windows Meeting SDK that holds the headers for the Custom UI event interfaces, the interfaces an app needs in Custom UI mode. As listed in the partner-built Zoom plugin's Windows Meeting SDK guide, each of the four interfaces has its own header there. `ICustomizedUIMgrEvent` is declared in `customized_ui_mgr.h`, `ICustomizedVideoContainerEvent` in `customized_video_container.h`, `ICustomizedShareRenderEvent` in `customized_share_render.h`, and `ICustomizedImmersiveContainerEvent` in `customized_immersive_container.h`.